The Trimble SketchUp connector for Claude, which creates and iterates 3D models for use in SketchUp, provides three tools. Its listing in the Claude marketplace names them in this order:

- `build_model`
- `get_docs`
- `save_model`

These three are the full set of tools shown on the marketplace listing for the connector, which turns a conversation with Claude into a 3D model.